`com.anthropic:anthropic-java-aws:3.27.0` is one of two dependencies a Java project adds for the beta Claude Platform on AWS client; the other is `com.anthropic:anthropic-java:3.27.0`. Either Gradle or Maven works. In Rust, the `anthropic` crate is added with its `aws` feature, alongside `tokio` with the `macros` and `rt-multi-thread` features.

```kotlin
implementation("com.anthropic:anthropic-java:3.27.0")
implementation("com.anthropic:anthropic-java-aws:3.27.0")
```

```bash
cargo add anthropic --features aws
cargo add tokio --features macros,rt-multi-thread
```